**Q: We have dozens of repos, and I really don't want to copy the same approval rules into each one. Is there a central place for them?**

Claude Approvals has an organization policy for this: one policy file, kept in a single config repository, that applies the same rules across your GitHub organization. Create a repository named `claude-config`, write the rules in its `.claude/approvals.yml`, and merge that file into the default branch of `claude-config`. Start each `paths` pattern with `org:` and a repository name or wildcard, as in `"org:*/src/**"`.

The rules apply only in repositories that have the Claude GitHub App installed, so install the App on all of your organization's repositories. Protect the default branch of `claude-config` as well, since anyone who can push there can change the rules for your other repositories.